A procurement lead at an education startup has already committed spending to Anthropic and wonders whether it can cover the Claude usage of a new engineering tool, and whether it would cover the tool's own fee too. With linked billing (beta) in Cosmos by Harness, a Claude-powered software factory platform, a Claude Platform organization that Anthropic bills directly can be linked so that Anthropic bills for the Claude usage there. The customer can then draw on an existing Anthropic commitment or pay as you go. Two limits affect her budget. Some credits can't be used. Also, any subscription that Cosmos by Harness charges is billed separately. Her commitment could go toward the Claude usage, while a Cosmos by Harness subscription, if one is charged, would come as its own bill.